An agency's first Claude for Government administrator faces what seems like a loop. She has to get into the admin portal to set things up, but single sign-on isn't connected yet, so her agency login can't let her in.

Claude for Government handles this first entry by email. She opens a browser and goes to the sign-in page at her agency's Claude for Government address followed by `/gateway`. That page can email her a single-use sign-in link. Once inside the admin portal, she starts with the setup wizard. This step is needed even if she administered Claude for Government Web, because roles and administrative settings aren't copied from the web app.